Following an old tutorial, the developer of a wedding seating planner is about to pick a number for how many tokens Claude Opus 4.6 may spend reasoning about feuding cousins and table sizes. Small parties need little thought and large ones need a lot, so no single number feels right.

The tutorial describes extended thinking, the manual mode on earlier Claude models in which the developer sets `budget_tokens`. On Claude Opus 4.6, extended thinking is deprecated.

Adaptive thinking is the better fit, and Claude Opus 4.6 offers it. In this mode the model itself chooses how much to think. The developer influences that choice through the effort parameter instead of a token count, and effort defaults to `high` for Claude Opus 4.6 on the Claude API.